A developer building an internal code index asks Claude for the function names in a file, then picks them out of the prose with regular expressions that break whenever the wording changes.

Claude Code can return data in a fixed shape. With `claude -p`, its non-interactive mode, combine `--output-format json` with `--json-schema` and a JSON Schema definition:

```bash
claude -p "Extract the main function names from auth.py" \
  --output-format json \
  --json-schema '{"type":"object","properties":{"functions":{"type":"array","items":{"type":"string"}}},"required":["functions"]}'
```

This schema asks for an object with a `functions` array of strings. The response carries request metadata, such as the session ID and usage, and puts the schema-conforming data in the `structured_output` field. That field is absent if the run ends without valid structured output, so his script should confirm it is present before reading it.